A backend engineer at a language school sends lesson recordings to Zoom for transcription. The calls worked in the morning, and after lunch each one is refused with a `401`.

The Scribe runbook in the partner-built Zoom plugin for Claude gives two causes for a `401` or other auth failure: the wrong credential pair or an expired JWT, the signed token used to authenticate. Its credential checks list what has to be in place. A Build-platform issuer credential pair must be available. The JWT must be generated with `HS256` and an expiry of one hour or less. The secret stays server-side. Because her token worked earlier in the day, she checks its expiry first and generates a fresh one on the server. If the `401` persists, she confirms that she is signing with the Build-platform issuer pair.